Dashboard links and alert configurations are the signs that point to an organization's analytics tool when context is being gathered to customize a plugin. Two queries are suggested for surfacing them: the general "monitoring" OR "observability", and the product-specific "Datadog" OR "Grafana" OR "Mixpanel". Anthropic's knowledge-work-plugins repository records this advice in the "Knowledge MCP Search Strategies" reference of the cowork-plugin-customizer skill.